**Is it fair to say Zapier's Larisa Cavallaro thinks directing Claude Cowork matters more than knowing every step, but doesn't think execution has become effortless?**

Yes, both halves are accurate. Cavallaro, an AI Automation Engineer at Zapier, said in Anthropic's Claude Cowork customer Q&A that the barrier between "having an idea" and "shipping something" had collapsed. The skill that matters now, she argued, isn't knowing how to do every step. It is knowing clearly what you're trying to accomplish and being able to direct toward that outcome. She attached a qualification: "Execution is still real work, but the ceiling on what one person can ship has moved dramatically."